Green checkmarks appear beside every ended job in a furniture maker's catalog-description tool, including a few that produced nothing. The developer had assumed that a job reaching its final state meant success, after a colleague assumed the opposite.

Both readings are wrong for Claude Managed Agents. A session that ends on completion and one that ends on an unrecoverable error both reach `terminated`, which is irreversible and leaves the session unusable. The status alone signals neither success nor failure.

Two changes fix the checkmarks. When a session reaches `terminated`, the code fetches that session by ID to tell the two outcomes apart. While the session is active, the code watches its event stream for `session.error` events, because errors surface there and not as a status value. Redoing a failed description takes a new session at `/v1/sessions`, since a terminated one can't be used again.